**Confirming the Windows policy fix worked**

*I've added the Virtual Machines group to "Log on as a service." How do I know Claude Desktop's workspace is unblocked?*

Apply the change, verify it, and then test in the app:

1. For a Group Policy change, run `gpupdate /force` in a Command Prompt on the Windows device, or restart the device.
2. After the changed policy has reached the device, run the readiness check again. The **VM service logon right** line should read "SeServiceLogonRight granted".
3. Have the user restart Claude Desktop and start a task.

If the banner **A Windows security policy is blocking Claude's workspace** still appears, create a diagnostic report with **Help → Troubleshooting → Generate Diagnostic Report**, export the `.zip` file, review its contents, and send it to your Anthropic representative.